**Label transfer with an existing model**

To predict cell types in query data with a scANVI model that is already trained, a researcher loads it alongside the query `adata_query`:

```python
model = scvi.model.SCANVI.load(model_path, adata=adata_query)
```

The scvi-tools skill in the bio-research plugin of Anthropic's knowledge-work-plugins repository names two places to get such a model in its label transfer reference. Many published atlases supply one, and the same load call applies, with a path such as `"atlas_model/"`. The other place is reached with `hf_hub_download` from `huggingface_hub`, which returns `model_path`: the HuggingFace collection that scvi-tools maintains at huggingface.co/scvi-tools.